# Bundle Targets in the Anthropic Terraform provider

The Anthropic Terraform provider, installed from the source address `anthropics/anthropic`, manages an Anthropic organization and its Claude Managed Agents resources as code. It is in public beta, and its README warns that breaking changes may require updates to a configuration. One of its data sources is `anthropic_beta_claude_tag_bundle_target`.

A Bundle Target is a single attachment: one Bundle joined to one Slack channel, or one Bundle joined to one Slack workspace. Those two kinds of target are what the data source covers, although its documentation notes that more types of target can be added.

Reading a Bundle Target takes two arguments, both required and both of type String. The first, `bundle_id`, names the Bundle, and its value starts with `capp_`. The second, `target_id`, names the Bundle Target itself, and its value starts with `btgt_`.

The data source exposes five read-only attributes, each of them a String:

- `created_at`, the time the Bundle was attached
- `id`
- `slack_channel_id`
- `slack_workspace_id`
- `type`

The `type` attribute mirrors the two kinds of target. Its available values are "slack_channel" and "slack_workspace", matching a Bundle attached to a channel and a Bundle attached to a workspace.